`mcp_server_url` is the field through which an `mcp_oauth` vault credential names the MCP (Model Context Protocol) server it is for. Claude Managed Agents (beta) keeps MCP authentication in vaults, which are credential stores, and the agent definition holds none of it. A session receives the credential once the vault's ID appears in `vaultIDs`, as in this PHP example.

```php
// In the credential's auth array:
//   'type' => 'mcp_oauth',
//   'mcp_server_url' => 'https://mcp.slack.com/mcp',

$session = $client->beta->sessions->create(
    agent: $agent->id,
    environmentID: $environment->id,
    asyncTools: ['type' => 'enabled'],
    vaultIDs: [$vault->id],
);
```